Validation of `input_examples`, the optional example inputs on a Claude API tool definition, is the developer's job. Each example has to be valid against the tool's `input_schema`, the JSON Schema object that defines the expected parameters. The API usually catches a bad example and returns a 400 error, but that check isn't guaranteed. In some cases it is skipped, a schema with a `pattern` being one of them, and the invalid example then reaches Claude in the prompt.